**`store.connect_timeout_seconds` in the Claude apps gateway**

`connect_timeout_seconds` is an optional `store` field in `gateway.yaml` that controls how many seconds the Claude apps gateway waits when it opens a connection to Postgres. It takes a whole number from `1` to `60` and defaults to `5`. The gateway server must run Claude Code v2.1.274 or later to use it. Increase the value if connection attempts time out when a new gateway instance starts.

```yaml
store:
  postgres_url: ${POSTGRES_URL}
  connect_timeout_seconds: 15
```